**I'm new to this and building my first multi-step Zoom Chatbot API bot, the kind that sends cards with buttons. A teammate said I should keep users' personal details out of my logs while I debug it. Is that actually part of the guidance?**

Your teammate is right. In Anthropic's knowledge-work-plugins GitHub repository, the partner-built Zoom plugin has a team-chat skill whose example on multi-step Chatbot API workflows names two pitfalls, and one of them reads "Avoid storing PII in logs." PII stands for personally identifiable information. So when your bot handles a button click, updates its stored state and replies with the next card, whatever you log about that step should leave PII out. The other pitfall on that list is that webhooks can be delivered more than once, which the skill says to handle by de-duplicating on event ID if one is available.